# Walkthrough: a drag on a remote-desktop surface, with resized screenshots

A page embeds a remote-desktop view, and `claude-sonnet-5-5` must drag an icon across it with the browser use tool (`browser_toolset_20260801`). The accessibility tree often has nothing useful for such surfaces. The same holds for embedded video, canvas interfaces, heavily virtualized lists, and elements inside cross-origin iframes. In those cases the model looks with `screenshot` and `zoom` and acts by coordinate.

**The image.** Suppose a capture is too large for the model's image size limits. The API rejects oversized toolset images and does not shrink them, and a tighter per-image limit starts once a request contains more than 20 images. This executor therefore resizes every screenshot by 0.5. Using one output size throughout matters: the toolset declares no display dimensions, so returned screenshots are the model's only evidence of viewport size.

**The call.** `left_click_drag` takes coordinates for both ends:

```json
{
  "from": { "type": "coordinate", "x": 120, "y": 300 },
  "target": { "type": "coordinate", "x": 540, "y": 310 }
}
```

Values are integers measured from the top left of the rendered page; no window frame or desktop is counted. Zooming first would not alter this frame, either for the zoom's `region` or for later coordinates. Coordinates are also the sole option for `scroll`, `mouse_move`, `left_mouse_down`, and `left_mouse_up`, while the five click members and `hover` accept a coordinate or a reference.

**The conversion.** In Python, the executor undoes the resize before dispatch:

```python
FACTOR = 0.5

def to_browser(point):
    return round(point["x"] / FACTOR), round(point["y"] / FACTOR)
```

The drag runs from (240, 600) to (1080, 620). Working out which frame each point falls in is also the executor's task.